**What `/code-review ultra` does on Bedrock, Agent Platform and Foundry**

Someone using Claude Code through Amazon Bedrock, Google Cloud's Agent Platform or Microsoft Foundry who enters `/code-review ultra` gets a local review inside the current session. No fleet of reviewer agents launches in a cloud sandbox. The cloud review that this command normally starts, called ultrareview, runs on Anthropic's infrastructure as a research preview, and none of those three providers offers it.